Setting `workspace_id` in a Workload Identity Federation exchange request is mandatory in two cases: when the federation rule (`fdrl_...`) is enabled for all workspaces, and when it is enabled for more than one. The value has to be one of the workspaces the rule covers, or the exchange of the JWT for a Claude API access token fails. A rule enabled for just one workspace settles the question itself, and the minted token is scoped to that workspace.